**Once I've computed a realized rate from Claude's analytics endpoints, it's ground truth for that model, isn't it? It came from our own billing data.**

For some models it needs a second look. Where a Claude model's prices change with prompt length, which Anthropic's Pricing page covers as long context pricing, check the rate you derived against the Pricing page before using it. The derived rate is the amount from `GET /v1/organizations/analytics/cost` divided by the matching token count from `GET /v1/organizations/analytics/usage` in the Usage and Cost Analytics API. Group both reads by `context_window`, in addition to `model` and `service_tier`, where prices differ by it. The Pricing page is also where to see whether long context pricing applies to a model you use.